Three friends compare notes over lunch. One is training for a cycling race, one has started taking a GLP-1 medication, and the third simply wants to eat a bit better each week. They wonder whether a single nutrition tool is meant for people with such different aims, or only for one type of user.

Alma's Claude marketplace listing says the AI nutrition coach is "Built for anyone serious about eating better, from everyday health optimizers to GLP-1 patients and performance athletes." By that description, all three friends fall within its intended audience: the cyclist as a performance athlete, the second friend as a GLP-1 patient, and the third as an everyday health optimizer. The listing frames the audience by a shared seriousness about eating better, with those groups given as its range.